Claude Managed Agents lets Rakuten "scale safely without building agentic infrastructure ourselves," said Yusuke Kaji, Rakuten's General Manager of AI for Business, in Anthropic's case study on the company. He described agents that manage long-running tasks and generate apps, proposal decks and spreadsheets in sandboxed environments. Kaji also said: "With Managed Agents, our power users become like Galileo, contributing across domains far beyond a single specialty or discipline."